**I've defined my `Anthropic::BaseTool` subclasses in Ruby. Do I pass the classes themselves to Claude's tool runner, and how do I read the answers?**

Pass instances, created with `.new`, in the `tools:` array of `client.beta.messages.tool_runner`. That method builds the Anthropic Ruby SDK's tool runner (beta), which runs tools on Claude's request and continues the conversation. Loop over Claude's messages with `each_message`, and pick out text by checking `block.is_a?(Anthropic::Beta::BetaTextBlock)`.

```ruby
runner = client.beta.messages.tool_runner(
  model: Anthropic::Model::CLAUDE_OPUS_5_6,
  max_tokens: 1024,
  tools: [GetWeather.new, CalculateSum.new],
  messages: [
    {role: "user", content: "What's the weather like in Paris? Also, what's 15 + 27?"}
  ]
)

runner.each_message do |message|
  message.content.each do |block|
    puts block.text if block.is_a?(Anthropic::Beta::BetaTextBlock)
  end
end
```

The request above uses Claude Opus 5.6, and `client` comes from `Anthropic::Client.new`.